**What's the JSON shape for an image in a Claude API message?**

Make the user message's `content` a list of blocks, and include one block whose `type` is `"image"`. For a JPEG, the Claude Cookbook image tutorial (published March 3, 2024) uses this Python structure:

```python
{
    "role": "user",
    "content": [
        {
            "type": "image",
            "source": {"type": "base64", "media_type": "image/jpeg", "data": base64_string},
        },
        {"type": "text", "text": "Write a sonnet based on this image."},
    ],
}
```

The `source` object holds three fields. Its `type` is `"base64"`, which says the image is supplied as base64-encoded text. Its `media_type` is `"image/jpeg"` for a JPEG. Its `data` is the encoded string itself, here held in the variable `base64_string`. Note that there are two `type` keys: the outer one names the block, and the inner one names the encoding.